A consulting firm's IT manager, Aisha, is asked whether staff use Claude more inside spreadsheets, email, slides or documents. She does not need four separate reports. One call to List User Activity covers it, provided the organization is on a Claude Enterprise plan and her API key has the `read:analytics` scope.

```
GET /v1/organizations/analytics/users?date=2026-10-06
```

Every member's row includes `office_metrics`, which reports Office Agent activity broken out by Office product. It holds four objects: `excel`, `outlook`, `powerpoint` and `word`. All four share the type `AnalyticsOfficeProductMetrics`, so Aisha's script can read them with the same parsing logic, for example comparing `office_metrics.excel.message_count` with `office_metrics.word.message_count` for each person.